How does a Go program switch async tools on for a Claude Managed Agents session? It does so in the beta call `client.Beta.Sessions.New`, by selecting a union variant. The program builds an `anthropic.BetaManagedAgentsSessionAsyncToolsParamsUnion`, points its `OfEnabled` variant at an enabled params struct that may stay empty, and assigns the union to the session parameter named `AsyncTools`.

```go
asyncOn := anthropic.BetaManagedAgentsSessionAsyncToolsParamsUnion{
    OfEnabled: &anthropic.BetaManagedAgentsSessionAsyncToolsEnabledParams{},
}
session, err := client.Beta.Sessions.New(ctx, anthropic.BetaSessionNewParams{
    Agent:         anthropic.BetaSessionNewParamsAgentUnion{OfString: anthropic.String(agent.ID)},
    EnvironmentID: environment.ID,
    AsyncTools:    asyncOn,
})
```